# How to run a "phone a friend" check with Claude

A "phone a friend" check uses Claude and your connected email to find people in your own network who can judge a piece of work before you rely on it. It addresses the biggest barrier to checking Claude's output that participants named in Anthropic's 2026 Claude Academy study: lacking expertise in the subject. The report's remedy is a panel of experts, people whom you contact for a second read before shipping and help in turn when the topic is yours.

Tell Claude to go one step at a time and wait for your answer before moving on.

1. **Email.** Claude checks whether your email is connected. If not, it gives connection instructions and waits. It should not guess at names.
2. **The work.** Upload it, paste the text or paste a link. If it came from an earlier chat, Claude searches past chats. When it cannot, turn on "Search and reference chats" in settings or paste the content.
3. **Expertise.** Claude states in one line what the work is about and what expertise judging it would take.
4. **Search.** Claude looks through your email for people with that expertise: those who have discussed the topic with you, are copied on it, have answered your questions about it, or own the decision that it feeds into.
5. **Suggestions.** Claude proposes 2–4 people, each with a one-line reason and a short message that you could send.

Finish the prompt with three rules. Claude should prefer people who know the subject and will push back over people you simply email a lot. It should contact no one, since you will reach out yourself. It should not quote your emails in the suggested notes.